A data engineer on Oracle AI Data Platform (AIDP) who needs to ingest files, profile data and set quality rules, write a pipeline or repair one, provision a cluster, or debug via the Spark UI will find each of those tasks named in one plugin's marketplace listing. Oracle makes that plugin for Claude Code and calls it the Oracle AI Data Platform Workbench Engineer Agent.